**When the session dies after round five**

Five rounds into tuning a Claude-powered app against a fixed eval, the working session is cut off. Whether those five rounds survive depends on when progress was recorded. A loop that waited until the finish to save would leave the next session without its state. A loop that wrote state at the close of each round leaves behind `_state.json` and its `vN/` directories, and those are enough for a new session to carry on from the exact stopping point.